# Worked Example: Checking and Sharing a Figure in Claude Science

Priya, a postdoc on a Team plan, uses Claude Science inside Claude. She previously used the standalone Claude Science desktop app, which has closed. Claude has just run an analysis and produced a figure that she wants to check before her lab meeting.

**Tracing the figure.** In the old app she would have used Provenance. In Claude, she opens the figure and selects **Details**, which shows the code and packages behind it. The same action works for a table.

**Reading the steps.** Since Claude has run code in this chat, she selects the book icon at the top of the chat and reads through each step. This view stands in for the old app's Notebook. She notices a filtering threshold that she would like to try changing, but the view doesn't let her edit or run code, so she downloads it for Jupyter.

**Running the Reviewer.** On her Team plan, the desktop app's Reviewer used to run by itself after responses; Pro was the plan where it didn't. In Claude she has to either run it from the chat's activity panel or turn on auto-review. Because auto-review draws down usage faster and she needs only this one review, she starts it from the activity panel.

**Sending the result.** The old routine was to download files and send them. Now she shares a link to the result. Her Team plan also lets her share analyses with teammates, an option available on Team and Enterprise plans, so she shares this analysis with a colleague as well.